A seismology lab wants to close one session of its plotting agent for good while keeping the figures it produced. An administrator froze the agent earlier, and a graduate student who created it volunteers to do the cleanup.

On a self-hosted Claude Managed Agents server, archiving is irreversible and the session can lose `/workspace` afterward, so the order is fixed:

1. Follow all the steps to stop the session's sandbox.
2. Copy the files. With the sandbox stopped, mount the volume read-only. It's named `<project>-ws-<session-id>` on Docker Compose and `workspace-<sandbox-name>` on Kubernetes. Use a tool such as `tar` that doesn't follow symbolic links, and confirm the contents with `tar -tf`.
3. Archive the session.

The student can't do the last step. With the built-in roles, only an administrator can archive a session while an administrator's pause is in effect.